A visual effects house knows what each film costs in Claude Enterprise usage. The producer now asks what share of every film's figure was spent inside claude.ai projects, and the developer of the production budgeting app must split the totals.

The Usage and Cost Analytics API handles it with a second grouping. The existing cost report groups by `tags.claude_apps[cost_code]`, which covers projects, chats, and Claude Code and Cowork sessions. Add `claude_project_id` beside it, shown here as the Python SDK argument:

```python
group_by=["tags.claude_apps[cost_code]", "claude_project_id"]
```

For each tag value, the app then sums the rows that have a project ID. That sum is the portion of the value's cost that comes from projects.

Grouping by `tags.claude_apps` has limits, so check them before adding a dimension like this one or changing the range. The report is in beta for eligible Claude Enterprise organizations.